**How many exchanges Tres Finance supports**

Forty-seven exchanges were supported by Tres Finance when the tres-wallets-upload skill of the TRES Finance plugin for Claude Code was written. The skill treats that count only as a snapshot: Claude is told never to hardcode the exchanges and to retrieve them live instead. The authoritative list, with an `id` and a `displayName` for each exchange, comes from a GraphQL query sent through the TRES MCP that reads `allValidatedExchanges` inside `ledgerFilters`:

```graphql
query GetAllValidatedExchanges {
  ledgerFilters {
    allValidatedExchanges {
      id
      displayName
    }
  }
}
```